"How do I know when the early version has done its job?" asks Dele, who runs a small scheduling product for driving instructors. The app works, and he is unsure whether that is enough to move on.

Anthropic's Founder's Playbook for AI-native startups sets a different test. The exit condition for the minimum viable product (MVP) stage is genuine evidence of product-market fit: proof that a specific, identifiable group of users has found the product valuable. The playbook names three forms that proof can take:

- Retention: users return to the product.
- Revenue: users pay for it.
- Referral: users tell others about it.

The playbook treats the MVP stage as evidence gathering about the solution, so working software alone does not meet the condition. Dele needs to point to particular instructors and show that they come back, pay, or recommend the app.